A bike shop owner does not want to scroll through every receipt and shipping notice, but he does want to know they arrived. The inbox-manager skill in Anthropic's Small Business plugin files such mail in its "Handled" bucket, which covers receipts, newsletters, shipping notices, calendar invites already accepted, platform notifications and automated reports. The skill tells Claude to report this bucket as a count with categories, never as a list, and to keep it to one line. Its triage rules show the format:

```
41 handled — 22 receipts, 9 newsletters, 6 shipping, 4 platform notices.
```

If the owner is waiting on a particular parts delivery, he can ask to see any category, such as the shipping notices.